Someone who wants to look for a domain name, browse GoDaddy products, get email set up or run a GoDaddy store without leaving a chat has a Claude plugin aimed at those four tasks. It appears in the Claude marketplace on claude.com under the name GoDaddy, at claude.com/marketplace/plugins/godaddy, and the listing says all of this work happens from chat.